**Running above `high` effort with extended thinking disabled**

Setting `MAX_THINKING_TOKENS` to 0, or having `"alwaysThinkingEnabled": false` in your Claude Code settings, leaves extended thinking off. Combine that with an effort level higher than `high`, such as `xhigh`, and a model that doesn't accept the combination causes the API to refuse the request. Undoing the variable or the setting restores thinking; alternatively, `/effort high` or a lower level lets you continue without it. The message that marks this case begins `API Error: Effort 'xhigh' isn't available with thinking turned off on this model`.